**Q: I'm new here, and my company gave me Claude Desktop running on our own cloud provider. Is this a stripped-down chat box, or can I do real day-to-day work in it?**

It does much more than chat. Your setup is called Claude Desktop on third-party (3P), and its everyday-work features include Chat, the Claude tab, Projects, Artifacts, Design and Slides, and Memory. You also get scheduled tasks, code execution for analysis, file access, upload and export, global languages, and Auto mode in the Claude tab. Some of these have limits or need setup. Scheduled tasks run only while your device is awake, for example, and Auto mode in the Claude tab appears only after an administrator turns it on and needs a model that supports it.